**Annotated block: one Claude `search_result`, read field by field**

Retrieval-augmented generation (RAG) applications pass their own documents to Claude as `search_result` content blocks, which are available on all models. The block below describes a bicycle shop's returns policy.

```json
{
  "type": "search_result",
  "source": "https://help.example.com/policies/returns",
  "title": "Returns Policy for Bicycles and Parts",
  "content": [
    { "type": "text", "text": "Bicycles: Unridden bicycles can be returned within 30 days." },
    { "type": "text", "text": "Parts: Unopened parts can be returned within 60 days." },
    { "type": "text", "text": "Refunds: Refunds go to the original payment method." }
  ],
  "citations": { "enabled": true },
  "cache_control": { "type": "ephemeral" }
}
```

**`source`.** Every citation repeats this value, so a clear, permanent URL is the recommended choice. Whichever format the shop adopts should be the format used for all results across the application.

**`title`.** This value also travels with each citation. A good title is descriptive and truthful about what the result holds; "Returns Policy for Bicycles and Parts" qualifies, while "Page 7" does not. Titles should be formatted alike from one result to the next.

**`content`.** The policy is divided into three text blocks, one per topic. A citation identifies blocks through `start_block_index` and `end_block_index`, and its `cited_text` holds exactly those blocks' text. A citation of the parts rule alone therefore has `start_block_index` 1 and `end_block_index` 2. Had the policy been one long block, every citation would return all of it.

**`citations` and `cache_control`.** These two fields sit side by side at the same level of the block. The first switches citations on. The second caches the result for reuse across requests, lowering cost and latency when requests repeat. Prompt caching sets minimum cacheable lengths and other requirements, and those conditions apply here, so a result has to meet them to be cached.